**f-string escaping in `bedrock_entrypoint.py`**

`bedrock_entrypoint.py`, a Python file in Anthropic's archived Long-Horizon Coding Agent Demo, constructs JSON strings inside Python f-strings. In those places the curly braces have to be double-escaped, written as `{{` and `}}`. The project's onboarding guide lists this among its gotchas, notes that it has caused bugs, and asks developers to be careful when modifying that file.